Daisuke teaches music and maintains a lesson planner as an MCP App, an interactive UI that renders in Claude. He wanted saved plans to be called "week one.csv". Out of web habit he escaped the space, and students received a file named `week_20one.csv`.

The name comes from the last path segment of the `uri` passed to `app.downloadFile` (`@modelcontextprotocol/ext-apps` 1.1.2 or later), and percent-encoding there isn't decoded. Characters such as `%`, `:`, `"`, `*`, `<`, `>`, `|`, `~`, and `\` also become `_` in the saved name, which is how `%20` turned into `_20`. Daisuke writes a literal space instead:

```ts
uri: "file:///week one.csv"
```

He also rethinks names that include a lesson time, because the colon in `10:30` would be saved as an underscore, giving `10_30`.